**String or object: which type does `fallback_credit_token` take?**

*A teammate passes an object and it works. I did the same thing on the Claude API and got a 400 that demands a string. Is one of us on a broken version?*

Both forms exist, and the difference is probably a header. `fallback_credit_token` carries the credit from a refused request to its retry on another model. The object form is accepted only when the request includes the `fallback-credit-2026-07-01` beta. Leave the beta off, and an object fails with:

```text
fallback_credit_token: Input should be a valid string
```

Either add `fallback-credit-2026-07-01` to the `anthropic-beta` header or pass the token as a plain string. Send the same betas on the refused request and the retry, because a beta on only one can fail the match.